# Prompt Review: A Thin Reconciliation Request for Claude Cowork

**Submitted prompt:** "Reconcile March intercompany and draft the entries."

**Submitted working folder:** the two entity subledger exports only.

**Comment 1: the folder is incomplete.** Cowork reads from the folder you point it at, and writes the matched workbook and the journal entry (JE) draft back there. Besides both subledger exports, the folder should hold the FX rate sheet, your JE template, and last month's recon.

**Comment 2: last month's recon shapes the output.** With the prior workbook present, Cowork follows its tab structure, column names, and tie-out cells.

**Comment 3: "the entries" is underspecified.** Name each component: Dr/Cr (debit and credit), memo, and support reference. An entry drafted with all of those parts needs just one review before posting.

**Comment 4: no rounding rule is given.** Without a threshold, you may end up clearing pennies by hand. A line such as "treat anything under $25 as rounding" handles that.

**Suggested rewrite:**

```
Reconcile the March intercompany balances across both subledgers. Normalize FX to USD at the month-end rate, fuzzy-match by amount and reference, and sort the differences into timing, rounding, and true breaks. For every true break, draft the journal entry with Dr/Cr, memo, and support reference, and write the recon workbook to this folder.
```

Append the rounding line from Comment 4, with the amount your team uses. The rewrite also fixes the currency basis, the matching method, the categories for differences, and the destination of the workbook, all of which the original left open.